Priya maintains a support chatbot whose backend calls the Claude API, and her team lead has asked her to bring that code up to the API version dated October 21, 2026. She would like help with the migration from inside the tool she already uses.

Claude Code, Anthropic's agentic coding tool for the terminal and IDE, gained a command for this job in version 2.1.307. It is a subcommand of the `/claude-api` skill:

```
/claude-api api-version
```

The changelog describes its purpose as moving Claude API code to API version `2026-10-21`. Priya needs Claude Code 2.1.307 or later. She navigates to her project directory, runs `claude`, and enters the command in the session.